Non-baseline rows in the Summary table of the claude-api skill's full eval viewer each open a diff drawer when clicked, provided the eval has more than one variant. Every drawer should contain two things: a diff and a rationale. An empty drawer means the variant's `change.md` / `change.patch` files are missing. Before handing the report over, click every such row, since each variant has its own files.